An agent that needs to look up information on the web cannot rely on the built-in `web_search` tool if it runs on Amazon Bedrock, because Claude Managed Agents, which is in beta, does not offer that tool there. Web search is still possible on that platform by another route. Through Amazon Bedrock AgentCore Gateway, the agent can use AWS's Web Search Tool.